Status `401` is expected in the log of `mcp-proxy`, the proxy of a Claude Enterprise MCP tunnel, under one condition: the line was written before the member signed in. Signing in means clicking **Connect** on the connector in the member's connector settings in claude.ai. The exception covers only that earlier period. For the test tool call itself, the `request completed` line should show `200` or `202`, and a different status there means you should find where the request failed.